A shopper asking "where is my order," a request for a refund, return or exchange, a subscriber who wants to change, pause or cancel a plan, and a buyer who needs a different address, size or color on an order all fall within uses that one helpdesk vendor reports for its product. For cancellations, the stated use is the cancellation save. These use cases come from Richpanel, which lists them on its Richpanel AI page in the Claude marketplace.